**Cell formatting in the tres-recon-gaps table**

The tres-recon-gaps dashboard table, part of the TRES Finance plugin for Claude Code, formats each column differently. Fiat gap and Token gap values carry a sign and are colored blue or red. On-chain and Calculated balances are dim and have no sign. Pending txs shows an amber badge when the value is greater than 0 and "—" otherwise. In the Wallet column the name is on top with the short address below; clicking that address copies it to the clipboard and shows a toast.